# Reading Versus Writing on Zoom Whiteboard MCP

The tools reference in the Zoom plugin, a partner-built Claude plugin in Anthropic's knowledge-work-plugins repository, treats the tools of Zoom's Whiteboard MCP (Model Context Protocol) server in two different ways. The dividing line is whether a tool reads whiteboards or creates and updates them.

| | Read tools | Create and update tools |
|---|---|---|
| How many | Two | Six |
| Which | `list_whiteboards`, `get_a_whiteboard` | Every other tool in the catalog |
| Note in the reference | "Covered by the read workflow in this guide" | "Available on the Whiteboard MCP surface; validate request schema before use" |

On the read side, `list_whiteboards` returns the whiteboards that the current user or admin context can access, and `get_a_whiteboard` fetches a single board when given its `whiteboard_id`. These are the only two tools that the plugin's Whiteboard MCP guide marks as covered by its read workflow.

On the write side, five tools create whiteboards and one changes an existing board. That one is `update_a_whiteboard_metadata`, whose stated purpose is to update whiteboard metadata. Like the five creators, it comes with the instruction to validate its request schema, the definition of its accepted inputs, before use.

The scope names show read and write variants as well. A scope is a named permission attached to an access token. According to the plugin's reference, the protected-resource metadata for Whiteboard MCP advertised these three:

- `whiteboard:read:list_whiteboards`
- `whiteboard:read:whiteboard`
- `whiteboard:write:whiteboard`

Two of the advertised scopes contain `read`, and one contains `write`.